**Q: How does the ip-legal plugin decide how tough a cease-and-desist letter should sound?**

In send mode, the `/ip-legal:cease-desist` skill in Anthropic's claude-for-legal repository takes its tone from the practice profile, the configuration file that the plugin's cold-start interview writes. It reads `Default posture:` under `## Enforcement posture`, which holds one of three values: aggressive, measured or conservative. That value governs the letter's firmness, its deadline and its consequence language. The practice default is not final, though. If matter workspaces are enabled and the active matter's `matter.md` file contains a posture override, the matter-level setting beats the practice default. A team whose default is measured could therefore set one matter to aggressive.